# How to Prepare for the Regulatory Counsel Cold-Start Interview

The Regulatory Counsel plugin in Anthropic's claude-for-legal repository is set up with this command:

```
/regulatory-legal:cold-start-interview
```

Gathering a few things beforehand shortens the session.

**Have a description of the company ready.** The skill calls what your company does "the single most important context." Playbooks for a SaaS vendor, a hardware distributor and a services firm are completely different, and the answer indicates which regulators plausibly belong on your watchlist, the list of regulators the plugin monitors. Paste a link to the company website, the "about" page, a Wikipedia article or the latest 10-K. One sentence also works: what you sell, to whom, and whether through direct sales, channel, marketplace or subscription.

**Find any tracking document you already keep.** An existing watchlist, a regulatory-tracking spreadsheet or an earlier gap-analysis memo can be pasted or shared by file path, and the regulators and materiality criteria are extracted from it. Without one, expect separate questions on which regulators you watch, why you watch each, and which ones you skip but maybe shouldn't.

**Prepare your own words if your practice is unusual.** International arbitration, public international law, amicus-only work, academic consulting, pro bono panels, tribal court, military justice and maritime practice are among those the standard categories miss. Describe what you do, for whom, in which jurisdictions and forums. Claude is instructed to build the profile from that description and to flag which template fields were filled, adapted or left empty, because a forced fit is worse than a sparse profile that is true.

**Decide whether you want a memo.** If you uploaded no watchlist or gap analysis, you will be offered a standalone watchlist memo of your regulators, your reasons and the feeds behind them, suitable for circulating or giving to a new hire.